Last week a family office accountant tied a token sale to one purchase in TRES Finance. Today he wants to add a second purchase to the same sale and assumes he can send only the new one. That would drop the first. These links are spec-ID rules, which choose the acquisition lot for a disposal, and the `setSpecIdRules` mutation replaces all existing rules for the given outflow sub-transaction. The list that he sends therefore has to contain every rule that he wants to keep. The mutation takes a `subTransactionId` and a list of `SpecIdRuleInput` rules. The tres-cost-basis skill in the TRES Finance plugin for Claude Code tells Claude to always confirm with the user before executing it.

```graphql
mutation SetSpecIdRules(
  $subTransactionId: ID!,
  $specIdRules: [SpecIdRuleInput]!
) {
  setSpecIdRules(
    subTransactionId: $subTransactionId,
    specIdRules: $specIdRules
  ) {
    success
  }
}
```